`AssignTagsToZoomRoomsByLocationID` is the Zoom Rooms API operation that assigns tags to Zoom Rooms by location ID. It is a `PATCH` request to the `tags` path beneath a location:

```
PATCH https://api.zoom.us/v2/rooms/locations/{locationId}/tags
```

Although its path begins with `/rooms/locations`, the Zoom plugin's `rooms.md` reference in anthropics/knowledge-work-plugins lists it in the Zoom Rooms Tags group rather than under Zoom Rooms Location.